**How does the Claude API know where to get my file?**

*I set `type` to `"image"` on a content block, but I can't see where the picture itself is supposed to go. What am I missing?*

The block still needs a `source` field. On the Claude API, every image block and every document block (the block for a PDF) uses `source` to tell the API where the file comes from. The `source` object has its own `type`, separate from the block's `type`, and there are three options:

- `"type": "base64"` is for the file itself, written as base64 text inside your request.
- `"type": "url"` is for the public URL of the image or PDF.
- `"type": "file"` is for the file ID that the Files API returned when you uploaded the file earlier.

All three work for images and for PDFs.